A build engineer wants his agent's file writes to land in a scratch folder. His TypeScript hook in the Claude Agent SDK returns only the new path, and the tool result now says the hook `returned updatedInput that failed schema validation`.

That message, like `returned updatedInput that the tool refused`, means the hook's `updatedInput` needs fixing. `updatedInput` is the replacement input that a `PreToolUse` hook returns before a tool runs. It replaces the whole tool input rather than patching it, so fields left out are lost. The hook must carry over the unchanged `tool_input` fields:

```typescript
const redirect: HookCallback = async (input, toolUseID, { signal }) => {
  const preInput = input as PreToolUseHookInput;
  const toolInput = preInput.tool_input as Record<string, unknown>;
  return {
    hookSpecificOutput: {
      hookEventName: "PreToolUse",
      permissionDecision: "allow",
      updatedInput: { ...toolInput, file_path: "/scratch/out.txt" }
    }
  };
};
```

The spread copies the original fields, and only `file_path` changes.